# Troubleshooting `403 user_profile_not_billable` in Claude Platform linked billing

Linked billing, a beta feature of the Claude API, lets an OAuth app bill requests to a customer's Claude organization, which the customer has linked to one of your user profiles. When a request comes back with HTTP `403` and the code `user_profile_not_billable` (found in `error.details.error_code` on `/v1/messages`), work through four causes in order. Hold off on asking the customer to link again, because relinking the same organization repairs only the second cause.

**1. The credential on the request.** Two credentials are accepted: the app's operator service account and a customer's access token. An API key that isn't bound to a service account is refused. A service account that operates no OAuth app, such as an operator you have since replaced, is refused too. Correct the request.

**2. Operator-only authentication is off.** With that setting turned off, the customer's own access token is the only thing that can bill them. Your service account alone is refused, even while the customer shows as **Linked**. Send the access token, refreshing the OAuth tokens first if it has expired. When you hold no refresh token, or the refresh returns `invalid_grant`, link the customer again.

**3. The customer's organization.** Its status isn't visible to you, so ask how it pays for Claude API usage. It has to pay Anthropic directly, and it needs billing set up.

**4. Something only Anthropic can see.** If the customer is **Linked** and the request is correct, send the ID of a refused request to Anthropic support, or to your Anthropic account team if you have one.

A wrong credential for a customer who also isn't linked can produce `user_profile_billing_not_authorized` in place of this code, so handle the two codes together.